**Q: I assumed `allowedTools` was a whitelist, but my TypeScript agent still calls tools I left off it. Is that a bug?**

No, `allowedTools` isn't a whitelist. In the TypeScript Agent SDK's `Options` object for `query()`, `allowedTools` (a `string[]`, default `[]`) lists tools to auto-approve, apart from the calls that still need approval. Claude can still call the session's other tools. To block a tool, put it in `disallowedTools`:

```typescript
import { query } from "@anthropic-ai/claude-agent-sdk";

for await (const message of query({
  prompt: "Summarize this project",
  options: { disallowedTools: ["Bash"] },
})) {
  console.log(message);
}
```

The bare name `"Bash"` there removes the tool from Claude's context. The `allowedTools` option has one more effect to know about: if you name one of the task-tracking tools in it, Claude Code also opts the session in to them.